**Is there a way to get our Claude usage data out with code instead of clicking around?**

*Question:* We run Claude in several places across the company. Can I script an export of what's happening in all of them?

*Answer:* Yes, that is the job of the Claude Compliance API. It gives your organization programmatic access to three kinds of data: activity feed events, chat data, and file content. The pull spans all of your Claude deployments rather than a single one. Access is open to Enterprise plan organizations and to Claude Platform customers in Claude chats, while dedicated government deployments such as Claude for Government have a separate Compliance API. Endpoints, setup steps, and access key creation are covered in the Compliance API documentation on Claude Platform Docs.